Pushwoosh ManyMoney, a plugin in the Claude marketplace for working with a Pushwoosh project, lets users do setup work from inside their AI client. They can create audience segments and events. They can draft presets for four channels, namely push, email, SMS and in-app. Customer Journeys can be built through the plugin as well, and adjusted afterward.